An engineer at a game studio has just made the team's private design-wiki server reachable for colleagues in claude.ai. To confirm that it works, she runs `curl` against `https://docs.abc123.tunnel.anthropic.com/mcp`, then pastes the same address into a browser. Neither attempt gets her to the wiki, and she begins to suspect the deployment.

Those checks can't tell her whether it is healthy. With an MCP tunnel in Claude Enterprise, which connects a private Model Context Protocol (MCP) server to claude.ai, only Claude can send requests to the tunnel domain, here `abc123.tunnel.anthropic.com`. A browser and `curl` are the wrong tools for testing it. The test has to come from Claude: an Owner (a member with the Owner or Primary Owner role) adds the URL as a connector under **Organization settings > Connectors**, and she then uses that connector in claude.ai to try a tool call.